**Could someone show me a full workflow that makes the Claude Code GitHub Action review my pull requests?**

This one installs the `code-review` plugin and runs its skill whenever a pull request is opened, updated, marked ready for review, or reopened:

```yaml
name: Code Review
on:
  pull_request:
    types: [opened, synchronize, ready_for_review, reopened]
jobs:
  review:
    runs-on: ubuntu-latest
    permissions:
      contents: read
      pull-requests: read
      issues: read
      id-token: write
    steps:
      - uses: actions/checkout@v6
        with:
          fetch-depth: 1
      - uses: anthropics/claude-code-action@v1
        with:
          anthropic_api_key: ${{ secrets.ANTHROPIC_API_KEY }}
          plugin_marketplaces: "https://github.com/anthropics/claude-plugins-official.git"
          plugins: "code-review@claude-plugins-official"
          prompt: "/code-review:code-review --comment ${{ github.repository }}/pull/${{ github.event.pull_request.number }}"
          claude_args: '--allowedTools "mcp__github_inline_comment__create_inline_comment"'
```

Keep both `--comment` and the `claude_args` line, since they control where the review goes. On public repositories it runs only for pull requests from branches in the same repository. With a Claude subscription, swap the API key line for `claude_code_oauth_token: ${{ secrets.CLAUDE_CODE_OAUTH_TOKEN }}`.